Samir's team has Claude Code run a secret scanner before every commit Claude makes. The scanner occasionally crashes or hangs, and Samir doesn't want a commit to slip through unscanned during those moments.

His scanner runs as a hook, which is something of yours that Claude Code runs at a fixed point in Claude's loop. Here the event is `PreToolUse`, which fires before a tool call. The missing piece is the `onFailure` setting. On events such as `PreToolUse`, adding `onFailure: "block"` to the enforcing hook makes a crash or a timeout stop the action as well.

With that setting in place, a scanner outage blocks the commit rather than letting it through. Samir should put it on a `command`, `http` or `mcp_tool` hook, since those are the types to use for enforcing a rule; `prompt` and `agent` hooks ask another model to decide and aren't deterministic.